**Per-key usage that includes untraced requests**

*I want usage broken out by Claude API key, and it has to cover calls our OpenTelemetry traces missed. Where do I get that, and how fresh is it?*

Query the Usage and Cost Analytics API. It counts requests even when they have no spans, typically within 4 hours, so expect a delay rather than a live view. Group by `api_key_id` to see the usage of each Developer API key. That breakdown can help you spot a leaked key. Spans can't give you the same coverage, because their delivery is best effort and a caller can omit a request's spans by turning off the sampled flag in its `traceparent` header.